`CMA_WEB_TOOLS__ENABLED` is the environment variable for `web_tools.enabled`, the switch that gives agents on a self-hosted Claude Managed Agents server the `web_search` and `web_fetch` tools. Its default is `false`, so both tools start out off. That default flips to `true` as soon as any other `web_tools` setting is present. One such setting is `web_tools.max_content_tokens` (`CMA_WEB_TOOLS__MAX_CONTENT_TOKENS`), which has no default and limits how many tokens of a single fetched page `web_fetch` hands back to the model.